# Worked example: switching Claude Code to the system ripgrep on Alpine

A developer runs Claude Code on an Alpine Linux machine. She types an `@file` mention, the `@` reference that points Claude at a file, and a file that is plainly in her project isn't found. She decides to replace the `ripgrep` search binary that comes bundled with Claude Code with one installed by Alpine's package manager.

Her first step is the install. The `ripgrep` package lives in Alpine's community repository, and the command is:

```bash
apk add ripgrep
```

The second step tells Claude Code to use the new copy, which is the job of the variable `USE_BUILTIN_RIPGREP`. A value of `0` selects the system `ripgrep` over the bundled binary. Two places accept the setting: the shell environment, or the `env` block in `settings.json`. She chooses the settings file and writes:

```json
{
  "env": {
    "USE_BUILTIN_RIPGREP": "0"
  }
}
```

To find out whether the change worked, she runs the diagnostic from her terminal:

```bash
claude doctor
```

One line of the output matters here, the Search line. The text `OK (bundled)` on that line would tell her that Claude Code is still on its built-in binary. She sees the path of the ripgrep that she installed with `apk`, which confirms that Claude Code now uses the system copy.